**Claude Code: MCP server credential messages**

`MCP server "<name>" requires re-authorization (token expired)` is one of several Claude Code messages about credentials for a Model Context Protocol (MCP) server. `Couldn't read the stored credentials for MCP server "<name>", so the request didn't run` reports a request that was stopped. `A request to MCP server "<name>" was sent without your stored credentials` reports one that went out lacking them. The Claude Code error reference files all three under authentication errors.